# How to enable compaction in the Claude API Rust SDK

Compaction is a beta feature of the Claude API, so the Rust SDK (the `anthropic` crate, itself in beta) exposes it through `client.beta().messages()` rather than `client.messages()`. Three steps set it up.

**1. Import the beta types.** They live in `anthropic::types::beta::messages`. Most carry a `Beta` prefix, but `MessageCreateParams` does not, so take care to import that name from the beta module and not from `types::messages`.

**2. Add the header and the edit.** Setting a beta field does not add its header for you. Call `.add_beta("compact-2026-01-12")`, then pass a context management config that contains a compact edit.

**3. Send the request and store the whole reply.** Pass the response object itself to `add_message`.

```rust
use anthropic::Client;
use anthropic::types::beta::messages::{
    BetaCompact20260112Edit, BetaContextManagementConfig, BetaMessageParam, MessageCreateParams,
};

let client = Client::from_env()?;
let mut params = MessageCreateParams::new("claude-opus-5-6", [BetaMessageParam::user("Hello")], 16000)
    .add_beta("compact-2026-01-12")
    .context_management(BetaContextManagementConfig::new().add_edit(BetaCompact20260112Edit::new()));
let message = client.beta().messages().create(&params).await?;
params = params.add_message(message);
```

The last line matters. A response can include compaction blocks alongside its text. `params.add_message(message)` carries those blocks into the next request, whereas building the history from `message.text()` keeps only the text and loses them.

If the `create` call fails, remember that the SDK retries failed requests on its own, so the call does not need a hand-written retry loop around it.